**Anatomy of one PDF exchange with Claude's Messages API, in Python**

Two content blocks make up the user turn below: the document and the question about it.

```python
client = anthropic.Anthropic()
message = client.messages.create(
    model="claude-opus-5-6",
    max_tokens=1024,
    messages=[
        {
            "role": "user",
            "content": [
                {
                    "type": "document",
                    "source": {
                        "type": "url",
                        "url": "https://assets.anthropic.com/m/1cd9d098ac3e6467/original/Claude-3-Model-Card-October-Addendum.pdf",
                    },
                },
                {"type": "text", "text": "What are the key findings in this document?"},
            ],
        }
    ],
)

print(message.content)
```

The `source` object tells the API where the PDF comes from. A URL is one of three kinds, alongside base64-encoded data and a Files API `file_id`. Your platform determines which kinds are usable, and among those you choose by the PDF's location, its size and how often you use it.

A reply looks like this:

```json
{
  "id": "msg_01Hfp8YuFjQ55VgWbpdHDehB",
  "type": "message",
  "role": "assistant",
  "model": "claude-opus-5-6",
  "content": [
    {
      "type": "text",
      "text": "This document is an addendum to the Claude 3 model card, reporting updated evaluation results. The key findings include..."
    }
  ],
  "stop_reason": "end_turn",
  "usage": {
    "input_tokens": 45000,
    "output_tokens": 300
  }
}
```

Claude's analysis arrives as text blocks in `content`. Token consumption appears in `usage`: in this sample, 45,000 input tokens and 300 output tokens.

Correct code can still be refused for a reason outside the request. An organization admin is able to turn off PDFs by URL in the Claude Console, and from then on a request like this one fails with the error code `organization_media_urls_disabled`. The fix is to change the source and deliver the same PDF as base64 data or by `file_id`.